New team members often meet three terms at once when they start working with Claude models: model ID, alias and pinned snapshot. They may also notice that Claude Sonnet 5.5 is written `global.anthropic.claude-sonnet-5-5` on Amazon Bedrock (bedrock-runtime) but `claude-sonnet-5-5` on Microsoft Foundry. To learn how IDs, aliases and pinned snapshots each work, they can read a single Claude Platform page at https://platform.claude.com/docs/en/about-claude/models/model-ids-and-versions, whose title is "Model IDs and versioning".